**Planning to bolt web fetch onto our terminal assistant, which runs commands through a client-side shell tool. That's just a retrieval feature, so no prompt changes needed, right?**

A prompt change is worth making. On the Claude API, web fetch and web search enable code execution automatically, so adding either one gives your assistant a second execution environment: Anthropic's sandboxed container, next to the shell that you control. The two share no variables, files or state, and Claude needs to tell them apart. System prompt instructions that distinguish the environments are especially important in this setup. Say that the sandbox is for general-purpose computation, that your shell tool is for the user's local system, files or data, and that outputs must be included explicitly in later tool calls to cross between them.